# Cron expressions, timezones and daylight saving time in scheduled deployments

A scheduled deployment in Claude Managed Agents lets an agent start sessions on its own, on a recurring cadence. The feature is in beta (header `managed-agents-2026-04-01`). The cadence is defined by the deployment's `schedule` object, which holds an `expression` and a `timezone`:

```json
{
  "type": "cron",
  "expression": "0 20 * * *",
  "timezone": "America/New_York"
}
```

**The expression.** The syntax is standard POSIX cron, with five fields in this order: `minute hour day-of-month month day-of-week`. In the example, minute is `0`, hour is `20`, and the other three fields match everything. The finest granularity is one minute. The Claude Console can generate cron expressions and validate them.

**The timezone.** The value is an IANA timezone identifier, such as `"America/New_York"` or `"America/Los_Angeles"`.

**Wall-clock matching.** The schedule is matched literally against local clock time in the chosen timezone. The example therefore fires at 8:00 PM in New York all year, under EST and under EDT alike.

Literal matching has two consequences on the days when clocks change. On a spring-forward day, a local time that never occurs, such as 2 AM, is not triggered, so that day's run is missed. On a fall-back day, a local time that occurs twice fires twice. A job that can tolerate neither outcome should be scheduled outside the 1–3 AM local window, or should use UTC as its timezone.